Reading click data for short links from Claude is handled by a group of four tools. Two carry "analytics" in their names, `get_analytics` and `get_analytics_by`, and two carry "clicks", `get_clicks` and `export_clicks`. All four belong to the connector that Linkly, a platform for link management and analytics, lists in the Claude marketplace.